`active_v2` is the second ruleset version in the Claude Cookbook guide "Content policy enforcement with Claude". It is a new Python dictionary that combines the current ruleset, `active`, with `addition`, the output of the guide's `compile_single_rule` helper. Derived fields (values judged by the model) are merged, rule lists are concatenated, the `uncompilable` list carries over, and the result is validated again.

```python
active_v2 = {
    "derived_fields": {**active["derived_fields"], **addition["derived_fields"]},
    "rules": active["rules"] + addition["rules"],
    "uncompilable": active.get("uncompilable", []),
}
assert not validate_document(active_v2, schema, context_schema)
```